# Installing Claude artifacts as apps: the three organization settings

An artifact is something a user makes with Claude, such as a deck, a design, a doc, or a dashboard. On Claude Team and Enterprise plans, a beta feature lets users install artifacts as apps, and admins govern it from **Organization settings > Artifacts**. When the three settings described here are missing from that page, the beta has not yet reached the organization. A change to any of them takes up to about an hour.

The settings build on one another. **Install as app** is the base: it lets users install artifacts as apps, and it requires the Artifacts setting to be on. The other two both require Install as app.

| Setting | What it allows | Team default | Enterprise default |
|---|---|---|---|
| Install as app | Installing artifacts as apps | On | Off |
| App permissions | Apps asking for notifications, keyboard shortcuts, a menu bar or system tray item, and floating over other windows | On | Off |
| Full access to the computer | Apps asking to run programs and to read, change, or delete files without asking each time | Off | Off |

Some organizations depart from these plan defaults. Those with customer-managed encryption keys (CMEK) or organization-wide zero data retention (ZDR) begin with all three settings off, and so do some K-12 organizations. No K-12 organization can turn on Full access to the computer. Organizations with HIPAA-ready configurations or a hybrid deployment can't turn on any of the three.

Zero data retention doesn't cover installed artifact apps. That holds both for organization-wide ZDR and for ZDR for Claude Code.